Three checks tell whether a resumed reviewer really built on its previous pass: do the two runs share a session, did the follow-up repeat the first review's id, and how many earlier finding ids did it carry back? The Claude Cookbook's scheduled repository reviewer, written with the Claude Agent SDK for Python, reports these as `same_session`, `prior_review_id_echoed` and `recalled_findings`. A failure in any of them emits a separate `RESUME-LINK-BROKEN` marker. The three values appear together on the `RESUME-LINK` line. Below, `finding_ids` and `string_items` are the recipe's reply readers.

```python
prior_ids = finding_ids(first.payload)
recalled_ids = string_items(second.payload.get("previous_finding_ids"))
matched = sorted(set(recalled_ids) & set(prior_ids))
echoed = second.payload.get("previous_review_id") == FIRST_REVIEW_ID
```